**Which Claude products is a member using?**

To compare how one person uses different Claude products, a Claude Enterprise organization can read a single row of analytics data. Claude Science activity sits in `science_metrics`, Office Agent activity in `office_metrics`, and Claude Design activity in `design_metrics`. Cowork appears under `cowork_metrics`, Claude Code under `claude_code_metrics`, and Claude.ai under `chat_metrics`. The total of web searches performed is given as `web_search_count`. These rows come from List User Activity (`GET /v1/organizations/analytics/users`), a beta Claude API endpoint called with a `read:analytics` key.